**Container reuse in the code execution tool**

Container reuse means sending the container ID from an earlier Claude API response with a new request, so files created before remain available. With `code_execution_20260120` or later and programmatic tool calling, Python interpreter state persists too; Claude Haiku 4.5 lacks that persistence. In this Python SDK example, `response1` is an earlier response that ran code:

```python
response2 = client.messages.create(
    container=response1.container.id,
    model="claude-opus-5-6",
    max_tokens=4096,
    messages=[
        {
            "role": "user",
            "content": "Read the number from '/tmp/number.txt' and calculate its square",
        }
    ],
    tools=[{"type": "code_execution_20250825", "name": "code_execution"}],
)
```